**My saved history has a `compaction` block with a `signature` in it. Can I use that history to start a message thread?**

Not with that block in the request. Only compaction on demand adds a `signature` to a `compaction` block, and the Claude API's message threads (beta) don't support compaction on demand. A request that includes `thread` returns a 400 error if it sends such a signed block, and the same happens if it sets the `compaction` parameter.

The beta header is a separate matter. Sending `compact-2026-09-04`, the header for compaction on demand, is still allowed on a thread. To keep using compaction on demand itself, send the full conversation without `thread`.